**Q: Turned on auto-connect for a managed MCP server in Claude Desktop, but some users aren't connected. Are they locked out? Where do I look?**

They aren't locked out. When the automatic sign-in doesn't work, the user signs in to that server with a click, just as for any other server. That fallback holds for both no-click switches in Claude Desktop 20.10192.0 or later, **Auto-connect** (`oauth.autoConnect`) and **Auto-connect with your identity provider** (`oauth.enterpriseManaged`).

To find the cause, open Claude Desktop's `main.log` on an affected device and search for either of these messages:

```text
auto-connect: not connected
auto-connect: left for Connect
```

The log gives the reason for the outcome under `why`.